**JSON Schema keywords in a Claude `input_schema`**

JSON Schema keywords let a Claude API tool's `input_schema` describe more than one flat string. `"format": "date-time"` and `"format": "email"` qualify strings. `"type": "array"` with `items` describes a list. A nested `"type": "object"` brings its own `properties`. `enum` lists a fixed set of values, and `minimum` sets a lower bound on an integer. These properties from the `create_calendar_event` tool show all of them:

```python
"start": {"type": "string", "format": "date-time"},
"attendees": {
    "type": "array",
    "items": {"type": "string", "format": "email"},
},
"recurrence": {
    "type": "object",
    "properties": {
        "frequency": {"enum": ["daily", "weekly", "monthly"]},
        "count": {"type": "integer", "minimum": 1},
    },
},
```